# How an organization's model limits can stop Claude Code from starting

An organization can restrict models through managed settings, and that restriction can keep Claude Code from launching. One case is a blocked default model, reported as `Claude Code can't start: your organization's managed settings block the default model`. The other is an allowed-model list, where only the models on the list may be used. That list is `availableModels`, and the matching text is `Claude Code can't start: your organization allows only the models listed in "availableModels"`.